**Translating a cURL body for Claude into a PHP call**

Someone converting a working structured outputs request from cURL to the Claude PHP SDK changes the spelling of two top-level fields and turns each message object into an array. A user turn becomes `['role' => 'user', 'content' => '...']`. The token cap and the output configuration lose their underscores: what the JSON body calls `max_tokens` is passed to `$client->messages->create()` as `maxTokens:`, and `output_config` is passed as `outputConfig:`.

```php
$client->messages->create(
    maxTokens: 1024,              // max_tokens
    messages: [['role' => 'user', 'content' => 'Extract the key information from this email: ...']],
    model: 'claude-opus-5-6',
    outputConfig: $outputConfig,  // output_config
);
```

`$outputConfig` is the result of `OutputConfig::with()`.